Kofi writes deployment automation for a sports analytics company on Claude Platform on AWS. His pipeline attaches the company's own encryption key to a Workspace but ignores the response, and he wonders where a mistake in the key policy would show up.

It shows up on the attach call itself. When a key is passed as `external_key_id` to the Update Workspace endpoint (`POST /v1/organizations/workspaces/{workspace_id}`) on Claude Platform on AWS, the key is validated against that Workspace at the moment it is attached. A key-policy problem is reported as an error on this update request.

His pipeline should therefore read the response and stop when the update fails. On this platform the value for an AWS KMS key is its ARN, and setting the field requires customer-managed encryption keys (CMEK) to be enabled for the organization.